A deployment checklist for self-hosted workers should include one beta header along with the environment ID and environment key. Because these Claude Managed Agents workers are in beta on every model, on both the Claude API and Claude Platform on AWS, the header is mandatory and does not vary with the model that the agent uses. Its name joins the feature and a date-style suffix: `managed-agents-2026-04-01`.